# The life of an async tool call in the Claude Messages API

An async call is a call to a custom tool that receives more than one result. Its life is governed by the `status` field of the `tool_result` block, which takes exactly three values: `"running"`, `"completed"` and `"failed"`. Anything else is refused with the 400 error `Input should be 'running', 'completed' or 'failed'`.

**The first answer is immediate.** The message directly after Claude's response must answer every call in that response, with the results placed ahead of any other content. Calls to the wait tool, which is always named `wait`, need an answer like any other call. A missing result, or one that sits behind other content, leads to `` `tool_use` ids were found without `tool_result` blocks immediately after ``.

**The first answer also decides the kind of call.** To leave a call open for more results, answer it with a running result:

```json
{
  "type": "tool_result",
  "tool_use_id": "<id of the call>",
  "status": "running",
  "content": [{"type": "text", "text": "The build has started."}]
}
```

The same block without `status` is final, whatever its text says about work just beginning. That call was never async, so a second result for it returns ``unexpected `tool_use_id` found in `tool_result` blocks`` and has to be dropped.

**The final result closes the call.** After a running result and then a final one, the call accepts nothing further. An extra result returns `was sent after the call ended`, and the fix is to drop that extra result.